A beekeeping logbook turns voice notes from the apiary into tidy hive records. Its developer is moving that feature from Claude Sonnet 4.5 to Claude Sonnet 4.6 and wants to read what Anthropic has published on each model, in two browser tabs side by side.

The documents to open are the system cards, which hold detailed documentation of Claude models. These two Sonnet versions each have their own:

- Claude Sonnet 4.5 System Card: https://www.anthropic.com/claude-sonnet-4-5-system-card
- Claude Sonnet 4.6 System Card: https://www.anthropic.com/claude-sonnet-4-6-system-card

A single digit separates the two addresses, so the developer checks that the first tab ends in `4-5-system-card` and the second in `4-6-system-card`. In both URLs the version's dot is written as a hyphen. The Claude Platform "Model cards" page at https://platform.claude.com/docs/en/resources/overview links to both.